Someone who wants a widget of their own design on an iPhone or iPad Home Screen can describe it to Claude in a chat and then place what Claude makes. This is the custom widgets feature of Claude for iOS, offered in beta to Pro, Max, and Ultra subscribers. A person who only wants a shortcut to a new chat, dictation, or a photo needs the separate Claude widget instead.